The marketing team at a furniture retailer asks Devon, their admin, to stop Claude from visiting a few websites and to approve a supplier portal. Devon knows the organization keeps lists for this but can't remember where they live.

He is looking for the site allowlist and blocklist, which Team and Enterprise organizations use to control the sites reachable through both the Claude in Chrome extension and the built-in browser in Claude Desktop. To edit them, Devon goes to **Organization settings > Capabilities**, finds **Browser access**, and selects **Manage site permissions**. Some organizations have a layout without **Browser access**. If that's what Devon sees, he opens **Organization settings > Claude in Chrome** instead, where the two lists appear under **Site permissions**. He can then add the unwanted sites to the blocklist and the portal to the allowlist.